Code Mode in Claude Code on Cloud Providers

Code Mode is an experimental feature of Claude Code that changes how Claude issues tool calls. With Code Mode on, Claude combines related tool calls into one piece of JavaScript. This approach suits jobs that need many tool calls. A typical case is an edit that has to be repeated across files, where the related calls can be gathered into a single script.

Anthropic's changelog on claude.com announced on November 23, 2026 that Code Mode had become available to people who use Claude Code through a cloud provider. The entry named four platforms: Amazon Bedrock, Google Cloud's Agent Platform, Microsoft Foundry, and Claude Platform on AWS. On each of them, the feature can be tried in Claude Code terminal sessions.

Availability on these platforms does not mean the feature is running. Code Mode is off by default, and it stays off until the user turns it on. A developer working in a Claude Code terminal session on Microsoft Foundry, for instance, will not be using Code Mode unless they have deliberately enabled it. The changelog entry describes the feature as experimental and presents it as something these users can now try.